**Reasoning check**

The reasoning check tests whether Claude or another AI assistant can deal with a misunderstanding in depth. Choose a domain you know well, write down a common misconception that people have about it, and ask the assistant to work through that misconception. The question to answer afterward is whether it addressed the actual confusion or just restated the correct fact. Familiarity with the subject lets you tell the two apart.